After a math check, a teacher may find that several students share a pattern traceable to a single prior-grade gap, so they can all be routed to it, or may find scattered on-grade confusions that call for different handling one by one. The teacher guide speaks to that distinction in two to three sentences, written in asset-based language and grounded in the coherence map. Anthropic's `k12-check-for-understanding` skill, in the `anthropics/k12-teacher-skills` GitHub repository, titles this final box "What to look for across responses".